Two symptoms can appear after leaving Claude Haiku 4.5 for the newer Haiku model: token totals climb although the prompts are unedited, and saved `thinking` content blocks don't work when a conversation is resent through an unlinked account. Both trace to behavior changes in Claude Haiku 5.5. Its newer tokenizer explains the first, adding roughly 30 percent, more or less depending on the text. Its account rule for thinking blocks explains the second, since only the account that produced a block, or one linked to it, can use that block.